The `data` array in the Claude API's List Compliance Group Members response (`GET /v1/compliance/groups/{group_id}/members`) holds member objects with four fields each: `user_id`, `email`, `created_at` and `updated_at`. The first two identify the member by tagged ID and by email address. The last two are timestamps for when the membership was created and when it was last updated.